Before ordering a batch of molecules for testing, Wei wants to drop the ones that do not look like plausible medicines. Her current method is a hand-built spreadsheet where she types in each molecule's greasiness, polarity, and hydrogen bond counts.

The ChEMBL connector for Claude replaces that typing with `get_admet`, a tool named after ADMET (absorption, distribution, metabolism, excretion, and toxicity). It provides calculated molecular properties for drug-likeness assessment. These include lipophilicity (ALogP), polar surface area, hydrogen bond donors and acceptors, Rule of Five violations, and QED drug-likeness scores. The values are calculated properties, so Wei should read them as such. After connecting ChEMBL in Claude, she can use a prompt of this form: "What are the ADMET properties for aspirin? Does it pass Lipinski's Rule of Five?"